`output_config={"effort": "medium"}` is the argument that runs a Python Messages API request at `medium` effort, the level balancing capability with moderate token savings. It goes into `client.messages.create` next to `model`, `max_tokens` and `messages`. The loop afterward walks `response.content` and prints only blocks whose type is `"text"`.

```python
client = anthropic.Anthropic()

response = client.messages.create(
    model="claude-opus-5-6",
    max_tokens=4096,
    messages=[{"role": "user", "content": "Compare SQL and NoSQL databases"}],
    output_config={"effort": "medium"},
)

for block in response.content:
    if block.type == "text":
        print(block.text)
```